The biggest opportunity and the biggest threat facing the user are stated right at the start of a competitor analysis produced with Anthropic's Marketing plugin. They form the key takeaway, which accompanies a 2-3 sentence overview of the competitive landscape. Together these make up the executive summary, the first item in the brief structure defined by the competitive-brief skill.